**Q: I run our company's Claude workspace. Is there somewhere that just tells me what I should be doing next as an admin?**

Yes, and it is called Home. Home is a page for admins on Claude's Team and Enterprise plans, and it collects the next steps for your organization in one place. When you open it as an admin, you can see what to do next for the organization on a single page. The claude.com changelog describes it in one line: "Home puts next steps for your organization on one page." If your company is on Team or Enterprise and you are one of its admins, Home is the page that answers your question.